**I have a bad habit of sidestepping hard questions. Would the practice screen in Claude's example debate simulator even notice, and what else does it judge?**

It notices. In Claude Academy's example Debate Practice Simulator, a React artifact (interactive tool) that Claude creates, the Practice Interface includes a performance dashboard tracking strong arguments, weak responses and dodged questions. Claude evaluates your answers in real time, analyzing your logic, evidence and rhetoric. The difficulty is adaptive too: the opponent presses harder when you dodge and acknowledges the points you make well. Opponent challenges appear on cards, and you reply through a response input on the same interface.